**Q: Reviewing a teammate's PR. They say the Anthropic SDK fails on the first 429 or 500 unless retries are switched on. True?**

That's mistaken. The Anthropic SDKs retry 429 and 5xx errors from the Claude API automatically, with no opt-in. They use exponential backoff, meaning the wait grows between attempts, and the default setting is `max_retries=2`. The 5xx range includes 500 (`api_error`) and 529 (`overloaded_error`), so those are covered too.

One 429 won't be resolved this way. If the organization has reached its usage tier's monthly spend cap, every retry fails until access resumes. That response lacks a `retry-after` header, and on the Messages API its `error.details.error_code` is `enforced_spend_limit_reached`, which the PR could check in order to handle the case separately.